**Keeping one route out of a refactor**

Adaeze leads a team that builds a warehouse inventory tool. She wants Claude Code to restructure the authentication module, but a teammate is rewriting the logout route this week, and overlapping edits would create merge conflicts. She needs a list of the affected files and a chance to strike one before anything changes.

Claude Code's plan mode provides that. Adaeze turns it on by pressing **Shift+Tab** until the mode indicator shows "plan," then describes the refactor. Claude Code analyzes the code and produces a numbered plan listing every file it will modify and the change in each. She can approve the plan as-is or amend it with an instruction such as:

```
> don't touch the logout route
```

No files are edited until she approves.